# Which key should download plugin archives?

In a Claude Enterprise organization, the Plugins API endpoint `GET /v1/organizations/plugins/{plugin_id}/versions/{version}/content` serves a plugin version's `.zip` archive to three kinds of credential.

| Key | Scope | Condition |
|---|---|---|
| Admin API key | `read:plugins` | None |
| Admin API key | `read:org_audit` | None |
| Compliance Access Key | `read:compliance_org_data` | Accepted only while the Compliance API is enabled |

**Does one scope keep members' personal plugins out of reach?** None of the three does. Each can download the files of plugins in members' personal marketplaces, and that includes files that claude.ai's admin settings do not show.

**Is the work confined to one organization?** Any of the three scopes will do. Unless the key is the cross-organization kind described next, the `organization_id` query parameter may hold only the ID of the key's own organization, and naming a different organization returns a 404.

**Does the work span several linked organizations?** Use a `read:org_audit` or `read:compliance_org_data` key that was created for all of the parent organization's linked organizations. Such a key can download archives, personal-marketplace plugins included, in any organization under the parent that has access to the Plugins API. It selects the child by passing `organization_id`, either as the child's UUID or as its `org_`-prefixed ID. A key with only `read:plugins` does not qualify for this.

**Does the key have no organization of its own?** Then `organization_id` is mandatory on every request it makes to this endpoint.